The four numeric `workflows` settings of a self-hosted Claude Managed Agents server split into two scopes. Two apply to a session: `workflows.max_open_runs` allows `10` open dynamic workflow runs by default, and `workflows.max_live_threads` allows `128` agents at once across all of those runs. The other two apply to a single run: `workflows.max_live_threads_per_run` permits `64` agents at once, and `workflows.max_agents_per_run` permits `1000` agents started in total.